A customer's user profile shouldn't change while a platform on Claude Platform still serves that Enterprise Frontier Safeguards (EFS) customer. If replacing it becomes necessary, the platform stays within the limit on changes. Deleting a user profile removes its eligibility mark, so a customer who keeps zero data retention (ZDR) is moved to a new, approved user profile before the old one is deleted.